**PitchBook Premium in the Claude Marketplace**

PitchBook Premium is a listing in the Claude marketplace, found at claude.com/marketplace/plugins/pitchbook. Its tagline is "PitchBook data, embedded in the way you work." The product brings PitchBook's private capital market intelligence into Claude, and PitchBook describes that intelligence as industry-leading.

The connection is powered by PitchBook's MCP (Model Context Protocol) server. Its stated audience is PitchBook clients, who can use it to search and analyze firms, deals, funds and key players while staying inside their AI workflows. According to PitchBook, this yields trusted insights for confident decisions, actionable intelligence and market benchmarking.

Twenty-three tools appear on the listing, and every name begins with the prefix `pitchbook_`. The two activities that PitchBook names, searching and analyzing, both show up in those names. Three tools are named for searching or for profiles: `pitchbook_search`, `pitchbook_get_profile` and `pitchbook_search_document_titles`.

Five more share the ending `_analysis`, and the middle of each name identifies a kind of material:

- News: `pitchbook_get_news_analysis`
- Call transcripts: `pitchbook_get_call_transcripts_analysis`
- Private market reports: `pitchbook_get_private_market_reports_analysis`
- Public market reports: `pitchbook_get_public_market_reports_analysis`
- The help center: `pitchbook_get_help_center_analysis`

Reports are split across two tools, one for private markets and one for public markets. The search, profile and analysis tools together account for eight of the 23.